Rafael administers the database for a chain of gyms. A colleague plans an assistant on Claude that tells members how many spots remain in tonight's classes, and Rafael asks who actually runs the query: Claude or their own code.

In tool use, Claude's structured way of requesting and receiving outside information, their own code does. During the data retrieval step, the developer's server, and not Claude, runs the code that fetches the requested information from external APIs or databases. Claude's part comes before and after: it asks for the specific data it needs, and later it writes the answer. So the colleague has to write server code that takes Claude's request, queries the class schedule database, and sends the retrieved data back to Claude. Claude then responds using both the member's question and the fresh numbers.